"Failed" is all that a car-parts marketplace's log says about three listings from last night's bulk run. The developer cannot decide what to do with them until the Rust job records what sort of failure each one was.

With the Message Batches API, a request that failed shows up as `MessageBatchResult::Errored(result)`, and its details are in `result.error`. The Anthropic Rust SDK converts that value into an `anthropic::ErrorEvent`, whose `kind()` method returns the kind of error.

```rust
let id = line.custom_id;
match line.result {
    MessageBatchResult::Errored(result) => {
        eprintln!("[{id}] {:?}", anthropic::ErrorEvent::from(&result.error).kind());
    }
    other => println!("[{id}] {}", other.kind()),
}
```

The conversion takes a reference, `&result.error`. Printing the line's `custom_id` next to the kind ties each error to its listing. Canceled and expired requests are separate outcomes and do not reach the `Errored` arm.